An existing restriction on who may reach API port 8400 loses its effect when self-hosted Claude Managed Agents on Kubernetes gains the egress gateway, `cma-egress`. The server chart's upgrade brings a network policy for the servers' pods that lets all sources in on that port, and a connection succeeds whenever any policy allows it. The same new policy shuts metrics port 9464. To preserve your restriction on 8400, edit `cma-server-values.yaml` and add `egressGateway.ownAPIPortPolicy: true`.